Pause protection has a limit on self-hosted Claude Managed Agents servers: it doesn't extend to the `/workspace` volumes of sessions that are terminated, archived, or deleted. Sessions in any of those three states can lose their volumes at any time, including while their agent is paused. An operator who needs files from such a session can't rely on the pause to hold the volume in place and should copy the files out.